Who creates and updates an agent, and who runs it? For Claude Managed Agents, Anthropic's recommendation assigns these jobs to different owners. Running sessions against a saved agent ID, called the data plane, is the work of application code such as a PHP backend. Creating and updating agents and environments, called the control plane, is the work of the command-line tool. The definitions themselves are kept as files under version control, and the command that syncs them is `ant apply`.